**Q: I'm an Admin on Claude Enterprise and I want to switch on the new version of projects for a few roles. The Projects page loads, but nothing is editable. What am I missing?**

The Projects page in organization settings requires Owner access (Manage). That page is where the new version of projects is turned on or off and where you choose which roles can use it. Admins see it as read-only, and so do custom roles that can manage members.

Owner access is a beta permission that gives a custom role all the admin permissions of an Owner. It applies only to users whose role is set to "Custom" and who are in a group assigned to that role. Either ask an Owner to make the change or ask to be given such a role.